A program manager's colleagues are mildly interested in the new AI tool but unconvinced, and she needs a first project that is quick to build and easy for everyone to see. Jon Blackwell, Manager of Business Systems at HubSpot, recommended one in Anthropic's Q&A on Claude Cowork: start with a Mission Control Dashboard. The prerequisite is configured connections, such as Google Drive, Asana, Slack and calendar. Once those are in place, Claude can pull context from all of them into one place. Blackwell described it as a low-effort, high-visibility win that makes the power of connected context tangible, and said it "tends to be the moment teams go from curious to convinced." Blackwell offered it as an early win that follows the upfront setup work.